A mobile game studio runs Terraform with a federation profile, and its federation rule covers both the QA and live workspaces. An engineer changes `workspace_id` in the provider block from QA to live, and the run now ends in an error.

With the Anthropic Terraform provider on the Claude API, a federation profile acts in its rule's workspace, unless its only OAuth scope is `org:admin`. A rule that covers all workspaces, or more than one, leaves a choice to make. The profile file's own `workspace_id` setting makes that choice, and the provider block's argument does not. The block's value only checks the result, so a profile still set to QA conflicts with a block pinned to live.

To fix it, the engineer sets `workspace_id` in the profile file to the live workspace's ID, matching the provider block.